Dozens of images in a single Claude call on Amazon Bedrock (`bedrock-runtime`) might run into a limit even though the token total looks safe. Large documents can have the same effect. Bedrock restricts how big a request body may be, and heavy attachments might hit that bound ahead of the token limit. The restriction is Bedrock's 20 MB request payload limit.